**I'm comparing my own prompt setup against what the consumer chat product does. Someone told me Anthropic posts a Claude Opus 5 prompt, but which product is it for, and where is it?**

The published prompt is the system prompt that Claude Opus 5 uses on claude.ai and in the Claude apps. You can read it here:

https://platform.claude.com/docs/en/release-notes/system-prompts/overview#claude-opus-5

The `#claude-opus-5` anchor at the end of the link points to that model's entry. Since you are tuning your own prompts, a different resource may also help: "Prompting Claude Opus 5" on Claude Platform describes behavioral differences and prompting patterns specific to that model. Keep in mind that Claude Opus 5 is a legacy model that is still available, and Claude Opus 5.6 is the current Opus.